# The token cost of standing work in the oncall-kit

Standing work is where an agent's token spend lives, according to `templates/routines.md` in Anthropic's oncall-kit, an unmaintained reference implementation for running Claude in an incident channel. Standing work means the routines that Claude runs on a schedule or when an alert arrives, and the kit is built to keep their cost low.

Four design choices serve that aim. The handoff runs weekly. The routine that watches alert channels is event-driven, so it costs nothing when nothing fires, and a storm of alerts is batched into a single triage. No item polls quickly. After a fix, verification consists of three bounded checks rather than a polling loop.

The kit also has, on purpose, no polling status service. Its optional weather routine puts a deterministic cadence guard in front of an event-gated compose step. The schedule fires often, yet most firings read two things, exit early, post nothing and cost a few hundred tokens. Events go to the channel, and the report page absorbs the rest.

| Work | Rough tokens |
|---|---|
| Single triage | 30–100k; page-severity with parallel fan-out can be several times that |
| Weekly handoff | 50–150k |
| Quiet week | about one handoff |
| Full weather cycle | 2–5k |
| Weather early exit | ~0.3k |

These anchors are order-of-magnitude figures that depend on the model and the stack, and the kit tells teams to measure during their pilot.

One setting under the team's control dominates cost: which channels the watch routine covers. The template advises against watching high-volume channels whose alerts are rarely actionable, and says to fix those alerts first.